**Building a status panel with one row per agent. What should flip a row to "working", and what to "retrying"?**

Two events on the session stream cover those states in a Claude Managed Agents multiagent session (beta), where every agent runs in its own thread:

| Event | Meaning | Row label |
|---|---|---|
| `session.thread_status_running` | The thread started activity. | working |
| `session.thread_status_rescheduled` | The thread is rescheduling after a retryable error. | retrying |

Both payloads include `session_thread_id` and `agent_name`, so use the id to find the row and the name to caption it. You don't need to open each subagent's own stream for this, since both transitions show up on the session stream. Avoid showing a rescheduled thread as ended; termination has a separate event, `session.thread_status_terminated`.